After a food delivery startup reorganized its Claude support chatbot, customers began waiting longer for the first reply. The developer had added a step that reads the opening message, decides whether it concerns a refund, a courier or an account, and passes it to a dedicated conversation.

That step is a separate intent classifier, and the slowdown matches its known drawback. Routing a query this way takes an additional call to Claude, and the extra call can increase latency.

The classifier is meant for chatbots whose tasks are extremely varied, where specialized conversations with their own tools and system prompts are useful. With only three topics, the developer should weigh that benefit against the delay. The lighter options, to be considered before adding architectural layers, are optimizing the prompts and adding more tools to the prompt.